ChatPlace, a startup selling AI products to Instagram creators, runs internally on the same AI it sells. Anthropic's case study reports roughly 3x faster engineering velocity, with Claude Code working across architecture, code generation, debugging and documentation. The marketing team produces ChatPlace's own content with Virale, the company's content agent. Customer support runs on Claude connected to the live backend. CEO Ilia Pankratov said, "We built the tools, and we run on them ourselves."